Tomás manages engineering tools at a media company. He wants the Anthropic-operated Claude API behind his team's Claude apps gateway, but finance prefers paying through AWS Marketplace. The AWS example deployment he is reading uses Amazon Bedrock, and he wonders whether he has to start over.

He doesn't. Claude apps gateway also supports Claude Platform on AWS as an upstream, the service the gateway sends model requests to. Claude Platform on AWS is the Anthropic-operated Claude API with AWS authentication and AWS Marketplace billing. Tomás can use it in place of Bedrock or run it alongside Bedrock.

Three things differ from the Bedrock-scoped setup: the upstream entry, the credentials, and the IAM permissions. He should not reuse the Bedrock versions of those. Everything else in the AWS example applies unchanged, and the new upstream occupies the same position in the architecture.